SDK tracing is switched on in a music-streaming service's playlist generator, and every Claude call happens inside an application span, yet the Claude API's spans still land in traces of their own. The service is configured to pass trace context only in the B3 format.

The cause is the propagator, the OpenTelemetry component that writes trace context into request headers. The Claude API reads context from the W3C `traceparent` header, and the Anthropic SDK writes that header with the application's propagator. An application that uses a propagator other than W3C trace context, such as B3, must also add the W3C trace context propagator. It goes alongside B3 rather than replacing it.

Sampling carries over as well. The sampled flag in `traceparent` follows the application's sampler, and when the flag is off, the API doesn't emit that request's span or the spans under it.